**Why do attestations that never had a comment say one couldn't be loaded?**

*Every attestation on our Security posture page in claude.ai shows "This attestation may have a comment that couldn't be loaded." Most had no comment. I assumed I was missing a permission.*

Your role is not the cause. This message does not depend on role, and even an Owner might see it. Seeing it across the board is expected as well: the page puts the message on every attestation, whether or not that attestation has a comment. Its presence on a given attestation therefore does not tell you that a comment exists there. Start by reloading the page and trying again, and avoid clearing any attestation.